`deleted_at` is a field on every chat returned by the Claude Compliance API List chats endpoint, `GET /v1/compliance/apps/chats`. It holds a date-time string with the deletion timestamp if the chat was deleted, and null otherwise. Two other fields change once it has a value: the chat's `name` comes back empty, and its `tags` map is empty as well.